A wrong reference image costs 50× more once it has passed through Seedance than when it is caught early, according to the QuickDesign skill in anthropics/claude-plugins-community. The claim comes from an asymmetry: roughly 400-600 credits and 3-5 minutes for a Seedance reference-to-video (R2V) render, against roughly 12-48 credits and 30-60 seconds for the Nano Banana image edit (a "banana edit") that feeds it. On those numbers the skill treats a 30-second wait for the user's visual approval, its Gate 2, as cheap insurance.